An email address can travel in a model call's headers when a self-hosted Claude Managed Agents server is set to identify session creators, because a single sign-on subject may be one. For that reason, your model gateway should strip the subject header and the issuer header before passing the call on. Use the two headers to meter usage at the gateway, and don't base access decisions on them. Calls made to an inference provider's own hostname don't include them, since the server omits both. The headers come from the `creator_subject` and `creator_issuer` sources in `inference.headers`.